The self-hosted Agent Proxy for Claude Code, which Anthropic made available in beta on December 18, 2026, gives Claude Code sessions running on an organization's self-hosted runners a route to the organization's internal APIs and tools. The sessions are not handed the credentials for those services; the proxy adds the credentials to requests that are allowed.